**Three agent ideas: would memory help with any of them?**

*We're brainstorming! One agent works on the same project over many sessions, another should stop repeating mistakes we've corrected, and a third gradually collects reference notes. Does Claude Platform have a feature that suits these?*

All three fit the Claude API memory tool, which lets Claude 4 and later models keep files that persist across conversations. Your first agent is the case of maintaining project context across multiple agent sessions. The second matches applying lessons from past interactions, decisions and feedback to new tasks. The third is building up a knowledge base over time. In each design Claude requests the file operations under `/memories`, and your application runs them against storage that you control.